To let an AI agent reach company databases and datasets, Block built a loop that starts and ends at Databricks. The large language model is served from a Databricks endpoint and connected to the agent, and the agent can then call back into Databricks for data. The agent in this design is codename goose, running Claude as its default model, and the description comes from Block engineer Bradley Axen in Anthropic's Block case study.